**An expense split in which nobody owes anything**

A flat-share app asks Claude to read a group chat and work out each roommate's share of the bills. In the Python model, the shares field is `dict[str, float]`, mapping a name to an amount. Every response parses cleanly, and every time the field is `{}`.

The cause is how the SDKs handle dictionary fields in structured outputs, the Claude API feature that holds responses to a JSON schema. The field is sent as an object with no keys, so it returns empty with no error. `z.record()` in TypeScript fails identically.

Known keys can be listed in the schema. Roommate names differ between households, so an array of `{key, value}` items fits better here:

```json
{
  "type": "array",
  "items": {
    "type": "object",
    "properties": {
      "key": {"type": "string"},
      "value": {"type": "number"}
    },
    "required": ["key", "value"],
    "additionalProperties": false
  }
}
```